A language tutor tells the support desk that he installed the newest Chrome on his iPhone, yet his embedded Zoom lessons behave exactly as they did in Safari. The support agent needs to explain why switching browsers changed nothing.

On iOS and iPadOS every browser, Chrome and Firefox included, runs on the same WebKit engine. The browser support reference in the Zoom plugin for Claude, a partner-built plugin in anthropics/knowledge-work-plugins, therefore says that Zoom Meeting SDK for Web features there depend on the iOS version rather than the browser version. iOS 15.2+ brings SharedArrayBuffer support, which features such as sending 720p video require. iOS 16.4+ adds 720p in landscape mode and WakeLock. iOS 17+ has improved WebRTC performance.

The agent asks which iOS version the phone runs and suggests updating the operating system instead of the browser.